**What sets a plugin pin in Claude Enterprise**

A pin ties an organization-owned plugin to one version, and the Claude Enterprise Plugins API reports it as `served_version_pinned: true`. Three actions create one: a call to `POST /v1/organizations/plugins/{plugin_id}` that chooses a version, an administrator's version choice in claude.ai, and a publish into the plugin by a member or an administrator that goes through. There is no unpin operation, so the state is permanent. Repeating any of the three actions later pins the plugin again, either to the version it already serves or to a different one.